**Get Federation Rule and Update Federation Rule**

Get Federation Rule and Update Federation Rule are Claude API endpoints that share one path, which names a single workload identity federation rule by its `federation_rule_id`. `GET` retrieves the rule, and `POST` updates it.

```
GET /v1/organizations/federation_rules/{federation_rule_id}
POST /v1/organizations/federation_rules/{federation_rule_id}
```

The two operations have the same authentication condition: an OAuth access token with the `org:admin` scope is required, and Admin API keys are not accepted.